A verified organization that uses Claude Mythos 5.1 on the Claude API and also on Microsoft Foundry or Google Cloud can keep one model identifier across them. Both Google Cloud offerings, Claude Models on Google Cloud (Google managed) and Claude Models on Google Cloud (Anthropic managed), take the same unprefixed ID as the Claude API and Microsoft Foundry. That shared ID is `claude-mythos-5-1`.